The granular scopes reference in the Zoom plugin (anthropics/knowledge-work-plugins) lists these four Zoom Billing endpoints with a `:master` OAuth scope and no `:admin` option:

```
Download subaccounts' billing invoice reports   billing:read:download_invoice_reports:master
Delete subaccounts' billing invoice report      billing:delete:invoice_report:master
List upcoming renewal accounts                  billing:read:list_upcoming_renewal_accounts:master
Update billing information                      billing:update:billing_information:master
```

Two concern subaccount invoice reports, one lists accounts coming up for renewal, and one edits billing information.